An MCP Task, a long-running MCP call in a Claude Managed Agents (beta) session with async tools, has the same events as any other MCP tool call. Its `agent.mcp_tool_result` event comes when the call ends. The thread stays `running` while the task runs, so runtime accrues. The agent can't see the progress of a running MCP Task, even if the MCP server reports it.